An eval, as Claude Academy's Introduction to Evals course defines it, is a test that models take. It has three parts: realistic inputs, the answer expected for each input, and a way to grade what each model returns. Five engineers asked which Claude model handles a task best will offer five opinions, whereas an eval produces a number. An eval that starts small can still be useful.